**I'm reading the Zoom plugin's low-level RTMS example. What does it pull out of the webhook, and how does it handle both meetings and Video SDK sessions?**

The example, from the Zoom plugin in Anthropic's knowledge-work-plugins repository, is Node.js code built on the `ws` and `crypto` modules. It reads `server_urls` and `rtms_stream_id` from the webhook payload, then picks whichever ID is present:

```javascript
const WebSocket = require('ws');
const crypto = require('crypto');

const { server_urls, rtms_stream_id } = webhookPayload;
const idValue = webhookPayload.meeting_uuid || webhookPayload.session_id;
```

Meetings and webinars supply `meeting_uuid`, while Video SDK supplies `session_id`, so the `||` fallback lets one function serve all three products. In the example, `webhookPayload` is the argument to `connectRTMS`.